**Before archiving a workspace, check the OAuth apps that use it**

Archiving a workspace can cut off customer-billed traffic. In Claude Platform OAuth (beta), a `billing:attribution` connection loses its tokens, even an access token with time left, when the workspace those tokens run in gets archived. To see which workspace an app is set to run such tokens in, look at its default workspace, which the API names `connection_token_workspace_id`.